**Looping over chunks with `await foreach`**

Writing each response chunk to the console as the Claude API sends it takes one asynchronous loop in C#. Given an `AnthropicClient` called `client` and a `MessageCreateParams` called `parameters`, the same type used with `client.Messages.Create`, the Anthropic C# SDK code is:

```csharp
await foreach (var message in client.Messages.CreateStreaming(parameters))
{
    Console.WriteLine(message);
}
```

The loop variable holds one chunk per iteration. This syntax applies because `CreateStreaming`, like the SDK's other streaming methods, returns `IAsyncEnumerable`.